A contractor hired to add Claude-written captions to a real-estate listing site works on a laptop where he cannot install Amazon's command-line tool. He asks the client whether the project is blocked until that changes.

It is not blocked. Claude in Amazon Bedrock, the Messages API on the `bedrock-mantle` endpoint, has one required prerequisite and one optional one. The requirement is an AWS account with Amazon Bedrock model access enabled for the Claude models the project will use. That setting lives in the AWS console at `https://console.aws.amazon.com/bedrock/home#/modelaccess`. The optional item is the AWS CLI, installed and configured, and its purpose here is credential management.

The useful request to send the client is therefore about the account. If the captions will come from Claude Haiku 4.5, for example, the client should confirm that model access is enabled for Claude Haiku 4.5.